Each time a tester on a mobile banking team finds a defect, the same chores follow. She types out the steps to reproduce it, pastes an error trace into the ticket, and often ends up sharing her screen with a developer who had to stop coding to watch.

Jam's listing in the Claude Marketplace claims that Jam's MCP, which links Jam screen recordings to developer tools, removes those three chores: "No hand-typing repro steps, no copy-paste stack traces, no screen-share drama." The stated result is that developer tools get instant context and the developer stays in flow.

The reason lies in what travels with the link. When a Jam link is dropped into VS Code, Cursor, Windsurf or Claude, the listing says that the video, console, network and logs of the recording arrive together.